**`issueRelationCreate`**

`issueRelationCreate` is the Linear GraphQL API mutation that links two issues. Its `input` object has three fields: `issueId`, `relatedIssueId` and `type`. The linear-api skill's reference in the anthropics/claude-tag-plugins repository gives four allowed values for `type`, which are `blocks`, `duplicate`, `related` and `similar`.

```graphql
issueRelationCreate(input: {issueId, relatedIssueId, type})
# type ∈ blocks, duplicate, related, similar
```